# FAQ: starting and resuming conversations in Claude Code 2.1.304

Claude Code 2.1.304, released October 19, 2026, changed several things that people notice when a conversation begins or picks up again.

**Why did Claude Code warn me when I resumed an old conversation?**
The release added a warning for Pro and Max plans. It appears when resuming an inactive conversation would take a noticeable share of your 5-hour usage limit.

**Does the warning block me?**
No. You have two choices: resume anyway, or start a new conversation. In the new one, Claude can look up the previous conversation if you refer to it.

**Why did my cloud session answer before a plugin's MCP server was ready?**
In cloud sessions, the opening turn of a new conversation stopped waiting for the local (stdio) MCP servers that belong to plugins synced from claude.ai.

**Can a server still make the first turn wait?**
Yes. A server that sets `alwaysLoad: true` is the exception, and the first turn waits for it.

**I point Claude Code at a gateway with `ANTHROPIC_BASE_URL`. What changed?**
Tool search became on by default behind a custom `ANTHROPIC_BASE_URL`.

**What happens if the gateway rejects such a request?**
When the gateway's response is a 400 or a 422, Claude Code sends the request again with tool search left out.

**How do I know whether I have these changes?**
Run `claude --version` and compare the result with 2.1.304.